**Provider variables that affect Claude Code on the Anthropic managed service**

`CLAUDE_CODE_USE_BEDROCK`, `CLAUDE_CODE_USE_FOUNDRY` and `CLAUDE_CODE_USE_ANTHROPIC_AWS` must not be set when Claude Code should use Claude Models on Google Cloud (Anthropic managed). Remove them from the shell and settings files if Claude Code asks you to log in, or if `/status` shows another provider or no `API provider` line. `CLAUDE_CODE_USE_VERTEX`, the Google managed switch, can stay set. Also confirm that `CLAUDE_CODE_USE_ANTHROPIC_GOOGLE_CLOUD` is `1` and that `claude --version` prints 2.1.307 or later, running `claude update` if it's older. Restart Claude Code after changing a variable.